**After a Claude Managed Agents session finishes working on my GitHub repo, does its transcript get wiped automatically? And is this available outside the Claude API?**

Nothing is wiped automatically. Sessions in Claude Managed Agents are stateful resources, with or without a GitHub repository mounted, and a transcript persists until you delete it. The feature is not eligible for zero data retention (ZDR). There is one exception: self-hosted Managed Agents under Legacy ZDR.

As for availability, the feature is in beta on three platforms: the Claude API, Claude Platform on AWS, and Claude Models on Google Cloud (Anthropic managed). Its beta header is `managed-agents-2026-04-01`.